After wiring up a callback meant to print whenever a helper agent wraps up, Dana ran her agent on a few prompts and saw nothing. She doesn't know whether the wiring is broken or no helper ever ran.

A `SubagentStop` hook in the Claude Agent SDK runs when a subagent finishes, so the test needs a subagent to run. Dana registers the callback, shown here in Python:

```python
async def subagent_tracker(input_data, tool_use_id, context):
    print(f"[SUBAGENT] Completed: {input_data['agent_id']}")
    print(f"  Transcript: {input_data['agent_transcript_path']}")
    return {}

options = ClaudeAgentOptions(
    hooks={"SubagentStop": [HookMatcher(hooks=[subagent_tracker])]}
)
```

Then she asks the agent to delegate a small task to a subagent, such as listing the files in the current directory. When that subagent finishes, the `[SUBAGENT] Completed:` output appears with its ID and transcript path, confirming that the hook fires.